Hiro's evaluation job runs for hours, so he asked for Claude API tokens that last a full day. The token his job received expired after ten minutes.

The setting is `token_lifetime_seconds` on a federation rule, created with the beta endpoint `POST /v1/organizations/federation_rules`. It sets the lifetime of access tokens minted via the rule, accepts 60 to 86400 seconds and defaults to 3600 (1 hour). The value is an upper limit, because minted tokens are capped by this formula:

```text
max(60, min(token_lifetime_seconds, 2 × remaining assertion validity))
```

The assertion is the identity token the job presents. Hiro's had 300 seconds left, so the cap was `max(60, min(86400, 600))`, which is 600 seconds. An assertion with only 20 seconds left would give a cap of 60 seconds. To use the full 86400, the assertion would need at least 43200 seconds of validity remaining.